**While running the commit-commands plugin's `clean_gone` command I noticed some branches have a '+' in front of them. I take it that means they're tied to a worktree, and the worktree has to go first. Is that right?**

Yes, on both counts. The `clean_gone` command in the commit-commands plugin (anthropics/claude-plugins-official) attaches a note to its first step, which runs `git branch -v`. The note says: "Branches with a '+' prefix have associated worktrees and must have their worktrees removed before deletion." The command's script follows that order for each [gone] branch, which is a branch deleted on the remote but still present locally. It handles the worktree first and deletes the branch afterward.